A backend programmer at a logistics firm wants full control over how his server connects to live meeting streams, so he is writing the connection code himself instead of using Zoom's library. He asks which settings his code should read. This is a manual, non-SDK implementation of Zoom Realtime Media Streams (RTMS), and the `zoom-rtms` skill in the partner-built Zoom plugin lists three environment variables for it:

```bash
ZOOM_CLIENT_ID=your_client_id
ZOOM_CLIENT_SECRET=your_client_secret
ZOOM_SECRET_TOKEN=your_webhook_token   # For webhook validation
```

`ZOOM_CLIENT_ID` and `ZOOM_CLIENT_SECRET` carry the app's client credentials. `ZOOM_SECRET_TOKEN` is different: it is the webhook token, used for webhook validation. A webhook is the notification that Zoom sends to his server's endpoint, and RTMS processing begins with one. The names differ from the SDK's variables, which are `ZM_RTMS_CLIENT` and `ZM_RTMS_SECRET`.